**Modes picked in Slack before a Claude Tag channel is set up**

Someone tells Claude in Slack to reply only when @-mentioned, and afterward an administrator sets the channel up through the beta Claude Tag API for Claude Enterprise organizations. Claude keeps following the earlier choice, although it was never stored and the channel's JSON shows `null`. On a subsequent read, the API can show `{"type": "mention_only"}` where `null` had been. The field to check is `reply_mode`, and an empty value there doesn't prove that Claude is using `automatic`.